A founder running a three-person software shop has read plenty about AI agents in the abstract and now wants to see how companies that already ship them put a model to work inside a real product. She would rather watch practitioners than read another overview.

Anthropic's on-demand webinar "Building Agents with Claude Opus 4.8: Live Demos with Letta and Browserbase" is built around that kind of look. It presents an inside view of how two companies, Letta and Browserbase, use Claude Opus 4.8 to power their agentic products. Because the webinar is available on demand, she does not need to catch a live time slot. It is listed on claude.com among Anthropic's webinar resources under that title.